Thread scoping in Claude Managed Agents (beta) live previews means that a stream connection previews only the thread it is reading; activity on any other thread is never previewed there. This explains one symptom: buffered events arrive, but no `event_start` or `event_delta` preview events come with them. The turn may have run on a different thread. The alternative explanation is that this connection did not opt in with `event_deltas[]`. To check the first possibility, list the session's threads with `GET /v1/sessions/{sid}/threads` and find which one ran.